**Account scope of Claude Haiku 5.5 thinking blocks**

A thinking block is the part of a model's output that carries its thinking. With Claude Haiku 5.5, each such block has a limited scope of use: it works in the account that produced it, and it works in an account linked to that one. It does not work in any other account. Developers who store Claude Haiku 5.5 conversations for later reuse should therefore keep track of which account generated the thinking blocks in them.